**Helping Claude Code check its work and remember**

The Claude Code team ranks letting Claude check its own output as its single most impactful practice. The tools it names for that job are the Desktop app, the Chrome extension and the bundled `/simplify` skill. A separate need is memory, and for that the team lists four tools: mentioning `@claude` in pull requests, the `/dream` and `/memory` commands, and the `CLAUDE.md` file.